During a night shift, an operations engineer pastes server errors into a small Ruby utility and lets Claude explain them. She has opened a streamed request with the Anthropic Ruby SDK, meaning that the reply arrives in pieces while it is generated, and now she wants only the readable words in her terminal, without sorting through events herself.

The `stream.text` helper serves this need. Iterating it with `.each` hands the block the text pieces of the response:

```ruby
stream = client.messages.stream(
  model: :"claude-opus-5-6",
  max_tokens: 64000,
  messages: [{ role: "user", content: "Explain this error: connection refused on port 5432" }]
)

stream.text.each { |text| print(text) }
```

One condition applies. On a stream that has already been consumed, `stream.text` yields nothing, so this loop belongs before any call to `stream.accumulated_message`, the helper that waits for the end of the stream.